Restricting Console Admin API keys does not necessarily settle who can see the flagged messages tied to Safety Cases on Claude Platform. Depending on the organization, other keys can read that content too, and for some of them the access spans each organization that shares their parent organization. When reviewing access around the beta Safety Cases API, look at keys that carry `read:org_audit` and keys that carry `read:compliance_user_data`.